A developer adapting an advisor workflow notices that one platform's entry in a private-investments brief includes a web address while another's has none, and that words like "estimate" still sit beside some numbers.

Both follow the alts-brief skill in Anthropic's Claude for Financial Advisors plugin. If a read (a data pull from a platform) returned a link to that platform's own disclaimer or terms page, the link goes whole into the platform's entry in the Sources line, which lists each platform read. If no link came back, the brief says nothing about that platform's disclaimer. The skill excludes disclaimer text, but a figure's own qualifiers are not disclaimers. An as-of date, an "estimate" or "approximately", and the name a platform gives a metric all stay with the figure they describe.